The aggregator is the last step of a parallelization workflow, the pattern that splits a complex task into specialized sub-tasks for Claude and runs them simultaneously. It is a final request to Claude, made once all the individual results have been received. That request passes in all the specialized analyses and asks Claude to compare them and make a final recommendation.